**Two free steps, then two billed ones, for checking thinking history**

Checking recorded Claude Sonnet 5.5 conversations for edits that invalidate thinking blocks can start at no cost: validate offline, then let 400s from the Claude API's token-counting endpoint show the breaks.

```text
python3 shared/preserved-thinking-migration/drop_block_probe.py captures/ --dry-run
python3 shared/preserved-thinking-migration/drop_block_probe.py captures/ --yes --count-tokens --mode error
```

Spending begins with the `drop_block` replay, which reads one conversation per file, and the optional run with `prefix_mismatch_behavior` "error" for the rejection text.

```text
python3 shared/preserved-thinking-migration/drop_block_probe.py captures/ --yes --json probe.json
python3 shared/preserved-thinking-migration/drop_block_probe.py captures/ --yes --mode error
```

All four commands run the same Python probe, `drop_block_probe.py`.